On a train with a small laptop, a contractor named Devon is upgrading a Java service in a terminal about 100 columns wide. He wants to see where the migration stands without finding a larger screen.

The code-modernization plugin for Claude Code has a live progress pane, an early-access feature that needs `CLAUDE_CODE_ENABLE_FUNCTION_HOOKS=1`. The pane does not open by itself on a terminal narrower than 144 columns. Whenever it is off screen, either because it was hidden or because the terminal is too narrow, a single row above the prompt takes its place. That row says where the workspace stands and holds a **show pane** button.

Devon can read the one-row summary for a quick status. If he wants the full map and module list, pressing **show pane** seats the pane at any terminal width, so the 144-column limit applies only to automatic opening.